Some edits to conversation history happen without anyone intending them. An app converts Claude API messages to its own types and back, or passes them through an SDK, and the content drifts; or a template writes live state, a counter or today's date into `system` on every request. On Claude Haiku 5.5 and other preserved-thinking models, where earlier reasoning is tied to the conversation that produced it, such changes break the later `thinking` blocks. Since the product gains nothing from them, they should simply be removed. The severity ranking calls them Tier 1, accidental.